**Two automation jobs, two Claude tools**

One team wants Claude to operate an application that is installed on a desktop computer. Another wants Claude to move through a website, read its pages, and interact with them. The first job calls for control of a desktop environment through the Messages API, which the computer use tool provides. The second fits the browser use tool, with the condition that the developer is the one who runs the browser.